**Refusal fallback middleware: the retry trigger**

The Claude SDKs' client-side refusal fallback middleware (beta) retries a request on another model under exactly one condition: the response has `stop_reason: "refusal"`. The refusal's category plays no part in the decision, so refusals of every category qualify. Errors are a separate matter. If the first request fails with an error, the middleware makes no retry, and your code receives that error in the usual way.